Thinking block clearing is a strategy within context editing on the Claude API. It manages the thinking blocks, which hold Claude's reasoning output, that remain from earlier turns of a conversation. Claude models differ here: on models that strip previous thinking blocks, the API drops them automatically when you pass them back, while on models that keep them, they stay in context unless you clear them with this strategy. Its companion in context editing is tool result clearing.